Watching token spend on a retail agent, a platform engineer wants the simplest two-week sales estimates to cost almost nothing. The `forecasting` skill in StockPilot, the Code with Claude 2026 workshop W5, ships a script for that case. When a forecast qualifies for Path A (horizon of 14 days or less, `is_seasonal` and `promo_next_month` both 0, and no promo, holiday or trend change mentioned), the agent runs the rolling-mean script with the SKU and the horizon as arguments:

```bash
python .claude/skills/forecasting/rolling_mean.py SKU-0057 14
```

According to the skill, this takes one Bash call and about 200 tokens, with no subagent. The script is about 20 lines long, and the skill suggests reading it when it needs adapting.